Ingrid, a partner at a local employment firm, often receives vague requests from US clients that omit how many people they are hiring or in what roles. This week a request arrives with all of it in the first paragraph.

It was built from the briefing template in the international-expansion skill of Anthropic's employment-legal plugin. The template opens by stating the planned number of hires, the country, the start date, the roles and the target headcount over 12 months. It also gives the preferred structure, which is EOR (employer of record), entity or undecided, and makes that preference subject to outside counsel's advice and tax counsel.

The template also specifies the form of her reply: "Please answer as questions with cites to primary law, not as a reference table." The stated reason is that the company wants to be able to track changes over time.